Tagging a backlog of support tickets with Claude is work nobody is waiting on in real time, so it can cost half as much. Claude Platform charges 50% of standard prices for Messages API requests that are handed over for asynchronous processing. Most such jobs finish inside an hour, though one can take up to 24 hours. The feature that offers this is the Message Batches API, and its endpoint is `POST /v1/messages/batches`.